Team members in nCino Mortgage can be administered from Claude through tools that carry `team_member` in their names. Creation and lookup correspond to `ncino_mortgage_create_team_member` and `ncino_mortgage_get_team_member`, while an org change corresponds to `ncino_mortgage_change_team_member_org`. Disabling and enabling have one tool each, `ncino_mortgage_disable_team_member` and `ncino_mortgage_enable_team_member`. All five belong to nCino Mortgage Admin MCP, a plugin listed in the Claude marketplace for administrators.